**Some of our users keep one Cowork conversation going for days. How do I ask the Compliance API for sessions that had activity since my last poll?**

Use `updated_at.gte` on `GET /v1/compliance/apps/sessions/local`, the Claude Enterprise list of local sessions (sessions on users' machines). It bounds by last activity rather than first: you get sessions whose last inference call, meaning the last Claude API call the client made in the session, is at or after the time you give.

```text
updated_at.gte=2026-07-09T00:00:00Z
```

You can combine it with the `created_at` filters. Adding it changes neither ordering nor pagination, so results remain sorted newest first by `created_at`, not by `updated_at`.